A ski-rental marketplace pivoted to camping gear, and its old listing-writer project on Claude Platform looks idle. A developer proposes switching it off "for now" and bringing it back if winter demand returns.

Archiving a workspace is permanent, so it can't serve as a pause. Once an admin opens the workspace's three-dot **More actions** menu in the Claude Console and selects **Archive workspace**, the following happens:

- Every Developer API key created for the workspace is archived within seconds.
- Keys scoped to the organization can no longer act in that workspace.
- The workspace is deactivated, and its historical data is kept for reporting.
- The Admin API continues to list the workspace's keys, marked as archived.

Any job still using those keys should be moved before archiving, because none of these effects can be reversed.